Priya, a developer at a hospital system on Claude Enterprise, hears that coding and Cowork tasks involving patient data are covered only in "local mode." She wonders whether the desktop app counts, or only her command line.

For HIPAA coverage, the terms have exact meanings. Claude Code (local mode) is Claude Code in the terminal and in the Code tab of Claude Desktop, so both of Priya's options qualify. Cowork (local mode) is Cowork in Claude Desktop. The Business Associate Agreement (BAA) covers these two after the Primary Owner applies the HIPAA configuration to them, a step separate from enabling HIPAA and currently limited to organizations with an Anthropic account team. After it is applied, cloud features such as Claude Code cloud sessions, Claude Code Remote Control, and Cowork in the cloud aren't available.